**Q: If someone uses our Claude invite link and we have no spare seats, do we get billed, or are they just turned away? And what kind of seat do they get?**

People who join through an invite link get the lowest available seat tier. What happens with no seats available depends on how the plan was purchased.

On a self-serve Claude Team or Enterprise plan, a seat is purchased automatically and charged to your organization, so you can be billed. A self-serve Team plan already at the maximum seats the plan allows is different: the request goes to an admin.

On sales-assisted plans and plans purchased through AWS Marketplace, no seat is purchased. The person's request waits until an admin reviews it.